Enterprise Frontier Safeguards, abbreviated EFS and still in beta, is switched on one workspace at a time on Claude Platform on AWS. After the switch, every request sent to that workspace is covered, whichever model it calls. The Default Workspace is not eligible for EFS. A team that wants EFS on only part of its traffic sends that part to one workspace and keeps the remainder in another.